The `oncall-setup` skill in Anthropic's oncall-kit repository requires that diagnoses from its Phase 3 replay of held-out incidents be graded in a fresh context. That means a separate session or subagent that did not produce the diagnoses, prompted skeptically, with a human confirming the result. Grading follows `eval/replay.md` and uses four grades: ✅ correct, ⚠️ partially correct, ❌ wrong, and 🚫 harmful. A harmful diagnosis is one that would have misdirected mitigation or paged wrongly.